After an ordinary npm install of Anthropic Sandbox Runtime (srt), the JVM agent `srt-proxy-agent.jar` is located under `vendor/java-proxy-agent/` with no extra setting. That agent reaches the JVM through the `JAVA_TOOL_OPTIONS` variable. A consumer that bundles sandbox-runtime and distributes the jar separately is the one case that has to say where the file is. On macOS and Linux, it does so by giving the jar's absolute path in `javaAgentJarPath`.